Dana's event-planning app pays for every request to its weather provider, so she wants her own Ruby code to decide when a lookup requested by Claude actually runs.

Manual tool handling in the Anthropic Ruby SDK leaves that step to her. She passes her tool, an `Anthropic::BaseTool` subclass named `GetWeather`, to `client.messages.create`. When `message.stop_reason == :tool_use`, she pulls the call out of the content as an `Anthropic::Models::ToolUseBlock`, executes the tool logic herself, and sends a `tool_result` back to continue the conversation.

```ruby
class GetWeatherInput < Anthropic::BaseModel
  required :location, String
end

class GetWeather < Anthropic::BaseTool
  doc "Get the current weather in a given location"
  input_schema GetWeatherInput

  def call(input) = ...
end

message = client.messages.create(
  model: "claude-sonnet-5-6",
  max_tokens: 1024,
  messages: [{role: :user, content: "Is it raining in Austin, TX?"}],
  tools: [GetWeather.new]
)

if message.stop_reason == :tool_use
  tool = message.content.grep(Anthropic::Models::ToolUseBlock).first
  # Execute your tool logic here
  # Then send tool_result back to continue conversation
end
```